`jwt.token_ttl` is the Idira Secure Workload Access trust domain setting to lower when a Workload Identity Federation exchange with the Claude API fails with `jwt_lifetime_too_long`. The other available fix is raising the federation issuer's maximum lifetime in the Claude Console. To see the current figure, subtract `iat` from `exp` in a decoded JWT-SVID, the workload's identity token. The result should be `3600` seconds or less unless that maximum has been raised.